Admins who want feedback from Claude Enterprise users without disturbing their work can collect it at natural breaks: between tasks in Claude Cowork, where a card shows up, or after a reply in chat. A task in progress is left alone, and nobody is shown the same questions a second time. This is how in-product surveys are delivered. When setting one up, the admin chooses the audience (everyone or selected groups), the surface (Cowork, chat or both) and the dates on which it starts and ends.